**`async_tools` on `POST /v1/sessions`**

`async_tools` is an optional body parameter of Create Session, the beta Claude API endpoint for Managed Agents sessions. It sets whether the agent can keep working and respond to messages while its tool calls run. The default is disabled. Support is limited to select models, and when the setting is `enabled` for a model that does not support async tools, session creation fails with an error.